# Decision Guide: Which Cause Fits a Zoom Video SDK Failure in Unity?

The partner-built Zoom plugin in Anthropic's knowledge-work-plugins repository has a preflight runbook for Zoom Video SDK apps in Unity. It pairs three quick probes, which are short tests of the integration, with a fast decision tree that maps a symptom to its likely causes.

## Start with the probes

The runbook lists three results to confirm:

1. Token issuance and the join flow succeed once, end-to-end.
2. Audio and video publish-subscribe operations complete with the expected callbacks.
3. Leaving and rejoining works without leaked listener or stream state.

## Then match the symptom

**Does the join fail immediately?** The decision tree names two suspects. The token may be invalid or expired, or there may be a session field mismatch.

**Is the media state stuck?** Look in two places. One is the listeners, where the trouble is a binding or ordering issue. The other is a permission or device problem.

**Did behavior become inconsistent after an update?** The runbook points to a version mismatch between the wrapper and the native SDK.

## Reading the branches together

The three branches differ in what the developer observes. The first concerns an immediate failure at the join, the second concerns media state that does not progress, and the third is tied to a recent update. The first two branches each offer more than one candidate cause, while the third offers a single one.